The lone backend developer of a recipe-planning app has been asked to protect the company's Claude data with an encryption key held in its own AWS account. She would rather be helped through the work than assemble key policies and commands by herself. Claude Code can set up this feature, which is called customer-managed encryption keys (CMEK) with AWS KMS. In Claude Code, she enters:

```text
/claude-api help me configure a customer-managed encryption key with AWS KMS
```

The feature being configured involves creating an AWS KMS key, granting Anthropic access to it, and using it in Claude Platform or Claude Enterprise. An organization whose Claude Console sidebar shows **Account managed by AWS** follows a different procedure, the CMEK setup for Claude Platform on AWS.